**Q: I'm new to this API. What information do I need on hand to remove a workspace from a telemetry destination, and where does it go in the request?**

You need two IDs, both strings, and both go in the URL path of the Claude API's beta Remove a Telemetry Destination Workspace endpoint:

- `destination_id` is the ID of the destination, which looks like `tdst_...`.
- `workspace_id` is the ID of the workspace being removed, which looks like `wrkspc_...`.

They fill the placeholders in this path:

```
DELETE /v1/organizations/telemetry_destinations/{destination_id}/workspaces/{workspace_id}
```

The destination ID comes first and the workspace ID last. If that workspace isn't on the destination's workspace list, the API responds with 404.